**Matching processor deposits to the books at month end**

Closing a month means checking that the money sent by PayPal, Square or Stripe agrees with the bank deposits shown in QuickBooks. Anthropic's Small Business plugin for Claude gives this job a dedicated document, which explains each of the three processors' settlement data and sets out one matching procedure for all of them. That document is the Payment Processor Settlements Reference, part of the month-end-prep skill in the anthropics/knowledge-work-plugins repository on GitHub.